To keep up with a credential file that the cluster keeps overwriting, a developer on a music-streaming playlist describer wrote a file watcher that rebuilds the Claude API client on every change. That watcher is unnecessary.

Under Workload Identity Federation (WIF), the Anthropic SDK swaps an identity provider's JWT for a short-lived Anthropic token and repeats the swap before expiry. At every exchange it reads the file named by `ANTHROPIC_IDENTITY_TOKEN_FILE` again, so a rotated projected token gets used automatically. Kubernetes service-account tokens, for example, rotate well before their `exp`.

One condition deserves a check before deleting the watcher. Tokens carrying a `jti` claim are single-use by default, so the file has to contain a new token by the time each refresh happens. If the SDK rereads a token it has already exchanged, that refresh fails with `jti_reused`.